Dana is hosting a meetup where everyone in the room will use the same API key, and she wonders how one attendee's cloud agents stay separate from another's. Anthropic's "Ship Your First Managed Agent" workshop, in the repository anthropics/cwc-workshops, expects this situation. Its `AGENTS.md` says a whole room may share one API key and gives the coding agent a rule that keeps people's resources apart.

The rule has three pieces:

- Create cloud resources only through `state.sync(...)`.
- Put `state.name(...)` in every `name=`.
- Put `state.owner()` in every `metadata=`.

Dana's attendees do not apply this by hand, since the coding agent writes all the code in `agent.py`. The `state.py` file is one of the workshop's fixed files, which the coding agent may not edit.